# How to Turn a PDF into a Shared Flipbook with the Flipsnack Connector for Claude

These steps take a PDF, such as a product catalog, to a flipbook collection that can be emailed or placed on a web page, using the Flipsnack connector from the Claude marketplace.

**Before starting.** Confirm that you have admin access to a Flipsnack workspace on a paid plan. The connector requires it.

**Step 1: Import the PDF.** The connector creates a new collection by importing a PDF from a public URL, so give Claude a public address for the file.

**Step 2: Adjust the collection.** Ask Claude to change the title, description or visibility. Display settings can be updated as well, including the player's look and feel, its controls, the background color, auto-flip and a password. Updating a collection is marked as destructive, which means Claude asks before it runs the update.

**Step 3: Send it by email.** Email sharing applies to a published collection. The connector sends it using the brand settings of your Flipsnack workspace.

**Step 4: Get the embed code.** For a web page, have Claude generate the collection's HTML embed code. You can choose fixed dimensions or responsive ones, and you can set a starting page. A catalog could, for instance, be embedded with responsive dimensions and a starting page at the product range that the web page describes.